Model Context Protocol (MCP) is an open protocol that standardizes how applications provide context to large language models. It is comparable to a USB-C port for AI applications: one unified way to connect AI models to different data sources and tools. With MCP, AI systems can keep context consistent across interactions and reach external resources in a standardized manner. The protocol is not unique to Claude.